**Worked example: a run of `/oc-status` in which Gmail fails**

This hypothetical sequence follows the instructions of `/oc-status`, the skill in the litigation-legal plugin (Anthropic's claude-for-legal repository) that drafts status requests to outside counsel, abbreviated OC.

**Start of the run.** The user's Gmail draft-creation MCP, the integration that lets the skill place drafts in Gmail, is authenticated. The skill therefore directs Claude to create one Gmail draft per matter, populating `to`, `from`, `subject` and `body`. These stay in the Drafts folder for the user to review and send Monday morning.

**Mid-run.** Suppose Gmail draft creation now fails. The skill makes no retry. It logs the failure, carries on with markdown drafts, and tells the user about the fallback to markdown-only output.

**End of the run.** The run summary accounts for each matter in two tables, shown here as in the template:

```markdown
## Drafted for

| Matter | OC lead | Last updated | Reason for inclusion |
|---|---|---|---|
| [slug] | [lead] | [date] | [stale / upcoming deadline / --all / --slug] |

## Skipped

| Matter | Reason |
|---|---|
| [slug] | recent update (last touched [date]) |
| [slug] | no OC email in log — update with `/matter-update [slug]` |
```

A slug is a matter's short identifier. The first table shows why each draft exists, and the second shows why a matter was passed over.

**Afterward.** The user can retry after fixing authentication. A matter skipped for lack of an OC email is corrected with `/matter-update [slug]`.